**Q: Everything I've read says a mobile app either embeds an API key or hides it behind a backend. Are those really the only two choices for Claude on Apple devices?**

There is a third for iOS and macOS apps: App Attest. With it, the app calls the Claude API straight from the device, carries no API key, and leaves you no proxy to operate.

Each installation uses Apple's App Attest service to prove that it is a genuine, unmodified build of the app you registered in the Claude Console. Anthropic then issues that device a short-lived access token, and the usage is billed to your workspace. Apps get this through the Claude for Foundation Models Swift package, which is in beta, requires the OS 27 betas, and has APIs that might change.